**How do I clear `subject` on my Google service account credential in Claude Tag without resending every setting?**

Send `null` for it. In the Claude Tag API (beta, Claude Enterprise organizations only), an update to `auth` on a `gcp_service_account_key` or `oauth2_jwt_bearer` credential changes just the fields you include, and `null` resets an optional one. Include `type`, plus the secret, since a setting is changing. The body for `POST /credentials/{credential_id}`:

```json
{"auth": {"type": "gcp_service_account_key", "key": "KEY_FILE_TEXT", "subject": null}}
```

`bearer` and `basic` behave differently: their `auth` object is replaced whole. Elsewhere, `display_name` replaces the name, while `allowed_hosts` and `path_prefixes` overwrite the entire list. Any field you omit keeps its value.